**`cost-optimize` is a sibling, not a prerequisite**

`cost-optimize` need not be run before `preserved-thinking-migration`; the two `/claude-api` workflows are siblings. They overlap because most edits that invalidate `thinking` blocks on preserved-thinking models, such as Claude Haiku 5.5 and Claude Mythos 5.1, also restart the prompt cache. A fix made for thinking therefore usually shows in cache-hit numbers. In the other direction, a mid-task cache-breaker, meaning a prefix edit that `cost-optimize` uncovers, is the same finding as a thinking break.